Warehouse pickers scan a damaged box and ask a handheld app what to do with it. On Claude Sonnet 5, the developer had switched off the model's reasoning phase so that the answer came first, using `thinking: {"type": "disabled"}`. He is now porting the app to Claude Sonnet 5.5 (`claude-sonnet-5-5`).

That line has to change. When Claude Sonnet 5.5 launched on September 28, 2026, one of the five ways Claude Sonnet 5 code could break involved this setting. Turning off up-front thinking, the reasoning done before the response begins, required a different type in place of `"disabled"`:

```
thinking: {"type": "between_tools"}
```

One condition came with it: the setting applied at `high` effort or below. The developer should check the effort level that the app requests and keep it within that range when sending `between_tools` to Claude Sonnet 5.5.